The courier-booking secret for a florist's delivery agent changes from time to time, and the agent updates it itself: its code retires the stored secret, then writes a fresh one.

Both steps are a problem on Claude Managed Agents (beta) when that code runs in a `limited` cloud sandbox. Calls that save vault credentials belong on the developer's own machine, in CI or on the company's servers. Archiving or deleting a vault or a vault credential from the sandbox in order to replace it is risky, because the first call can't be taken back. Once it succeeds, the old vault credential can never be used again, even if the call that saves its replacement fails, and the agent is left with neither. The florist's developer moves the update into a CI job and removes the archive-and-replace code from the sandbox.